**Q: Files pane shows raw HTML for files in my SSH session. Why?**

Check Claude Code's managed settings. Claude Desktop v7.37095.0 (2026-11-24) extended two keys there, `disableRemotePreviewScripts` and `disableBrowserExternalNavigation`, to also cover the Files pane in Code sessions. Where either key is `true`, the Files pane shows `.html` files from SSH and WSL as code. One key is enough to cause it.

An administrator who creates a new settings file to set one of these keys should also add `"parentSettingsBehavior": "merge"`, which keeps Desktop's policy:

```json
{
  "disableRemotePreviewScripts": true,
  "parentSettingsBehavior": "merge"
}
```

With that file in place, SSH and WSL `.html` files appear as code in the Files pane.